**Publishing a Claude Code plugin**

Publishing, for a Claude Code plugin, means getting the plugin listed in a marketplace. A marketplace is a JSON catalog that names plugins and records where each one can be fetched. Once a plugin is listed, other people can install it by name and receive the author's updates. An author has two publishing routes: run a marketplace of their own, or submit the plugin to Anthropic's directory. Sending someone the plugin's directory or a `.zip` of it shares the plugin but does not publish it.